After a merger, a grocery wholesaler's login server sits on an address block that isn't in the RFC 1918 private ranges, while its three MCP servers have ordinary private addresses. A developer drafts a one-line change that allows just the login server through the MCP tunnel's proxy for Claude Enterprise.

The proxy connects to addresses in its allowed ranges, by default the RFC 1918 private ranges. For a route that points outside them, add the narrowest range that covers the address to `upstream.allowed_ips`.

The one-line draft has a flaw: the list replaces the default, and all routes share it. The developer must also include the ranges that the three MCP servers use.

The setting goes under `gateway.config` in the chart values, or in `config/mcp-proxy.yaml` on Docker Compose. Dots denote nested keys, and any existing `upstream` key should be reused.